A reporting service for a travel company mirrors its staff's Claude conversations and prunes a row whenever a deletion event arrives. Over time the mirror collects old rows that return 404 when fetched, with no deletion event to match them.

The organization's retention policy is a likely explanation. In Anthropic's Compliance API, the Activity Feed records events under types such as `claude_chat_created` and `claude_chat_deleted`. When a retention policy deletes a chat, the feed records no `claude_chat_deleted` activity, so the absence of that event does not show that a chat still exists.

The service cannot rely on deletion events alone. It should also act on the read itself: a 404 `Chat conversation not found` means a hard delete through the API, retention removal, or a chat in an organization the key cannot read.